**We photograph receipts and want structured data back. Does one Claude capability flag cover both reading images and structured outputs?**

The Models API reports them independently, so check two flags. Vision support is `capabilities.image_input.supported`, and structured outputs support is `capabilities.structured_outputs.supported`. For `claude-opus-4-8` (Claude Opus 4.8), both are `true`. A Python SDK check that demands the pair:

```python
m = client.models.retrieve("claude-opus-4-8")
if caps := m.capabilities:
    fits = caps.image_input.supported and caps.structured_outputs.supported
```

The guard handles a `capabilities` value of `None`. In the raw JSON response, the two appear as sibling entries inside `capabilities`: `"image_input": {"supported": true}` and `"structured_outputs": {"supported": true}`.